Asking a user for a numeric value through MCP elicitation, the feature that lets tools request information on demand, allows an optional range set with `minimum` and `maximum` plus an optional `title` and `description`. The field's `type` is `"number"` or `"integer"`. The schema that holds these is NumberSchema, and the Model Context Protocol proposal SEP-1034 (2025-07-22, Final) gave it one more optional TypeScript field for a pre-filled value:

```typescript
default?: number;
```

Authoritative requirements live in the current MCP specification and its changelog rather than in that historical proposal.